Update downloads for Claude Desktop on 3P do not pass through the proxy configured for the app. Neither does traffic from the system browser, the OS identity broker, credential and header helper scripts, EDR (endpoint detection and response) sensors, or the workspace VM on Linux. Switching from a fixed proxy address to a proxy auto-config (PAC) file does not bring that traffic in. These exceptions belong to the proxy key `egressProxyUrl`, and they carry over to the PAC key `egressProxyPacUrl`.